A middle name or a shipping tier sometimes has no value, so the schema Claude follows must allow null. For a plain string in a Claude structured outputs schema, the form is `"type": ["string", "null"]`. A field defined by `enum`, `const` or `allOf` takes `anyOf` with a null branch:

```json
{
  "type": "object",
  "properties": {
    "middle_name": {"type": ["string", "null"]},
    "tier": {"anyOf": [{"enum": ["standard", "express"]}, {"type": "null"}]}
  },
  "additionalProperties": false
}
```

Both forms replace OpenAPI's `nullable`, which JSON Schema does not define and which Claude Sonnet 5.6 and Claude Opus 5.6 reject with a 400.